Sixty seconds is the shortest life you can give a federated Claude API token, and 86,400 seconds is the longest; leave the setting alone and you get 3,600. Left at its default, the token's access equals that of a workspace API key. These values come from the Workload Identity Federation rule that mints the token, through `token_lifetime_seconds` and the OAuth `scope`, whose default is `workspace:developer`. Rules created from certain product flows have a locked scope instead, such as `workspace:manage_tunnels` from the MCP tunnels create-tunnel modal.